The `user_profile_ids[]` filter narrows the Claude Admin API's External Storage list (`GET /v1/organizations/external_storage`), which shows buckets registered for Enterprise Frontier Safeguards (EFS). Each SDK spells the filter its own way:

- Python, TypeScript and Ruby: `user_profile_ids`
- C#: `UserProfileIds`
- Go: `UserProfileIDs`
- Java: `.addUserProfileId()`
- PHP: `userProfileIDs`
- Rust: `.user_profile_ids()`
- CLI: `--user-profile-id`